**Two of us attached the same Claude Tag Bundle to the same Slack channel by accident. Are there two attachments to clean up now?**

No. Each attachment of a Bundle (a named set of access for Claude) is called a Bundle target, and attaching a Bundle again in a place where it's already attached returns the existing target. The second request handed back the target that the first one created, with its `btgt_` ID. The same rule covers a repeat attachment to a Slack workspace. It applies to the same place only: a channel and its workspace are separate attachments. The Claude Tag API is in beta and limited to Claude Enterprise organizations.